**Why clients needed a `tools/list` call before using tasks**

With the experimental tasks in MCP `2025-11-25`, a client could not simply add the `task` parameter to all its requests, because sending it to a method or tool without task support was forbidden (MUST NOT). Support was declared at two levels: the method capability `tasks.requests.tools.call` and the per-tool field `execution.taskSupport`. The client had to prime its state with `tools/list` before any task-augmented request. The Model Context Protocol proposal SEP-2663, created on 2026-04-27, names this problem the fragile handshake: confusing, implicit, and easy to get wrong.